**Clause order for `catch`, `except` and `rescue` in Anthropic SDKs**

`catch`, `except` and `rescue` clauses around a Claude API call run from the most specific exception subclass down to the base class. Each category that the program handles differently gets its own clause. The main division is retryable failures (429, statuses of 500 and above, network errors) versus non-retryable ones (other 4xx statuses). One exception applies: a 429 caused by a monthly spend cap is not retryable. This chain shape holds for every Anthropic SDK except Go and Rust.